A payroll administrator has written out how she closes each month and wants to hand those instructions to Claude as a reusable package. She is unsure what form the package has to take.

Anthropic's "Complete Guide to Building Skills for Claude" defines a skill as a folder. Only one item in it is required, and three subfolders are optional:

```
SKILL.md      (required)
scripts/      (optional)
references/   (optional)
assets/       (optional)
```

SKILL.md holds the instructions, written in Markdown with YAML frontmatter, which is the YAML block that precedes the body of the file. Her month-end procedure belongs there. Because scripts/, references/ and assets/ are optional, a folder containing just SKILL.md meets the definition. She can add the other three if she later has executable code, supporting documentation or templates to include.